An organization's Claude Code managed settings mode has two possible forms in the beta Claude API, and each form has its own type. One is `BetaClaudeCodeManagedSettingsOrganizationMode`, and the other is `BetaClaudeCodeManagedSettingsRBACGroupsMode`. The type that covers both alternatives, and stands for the mode whichever of the two it is, is called `BetaClaudeCodeManagedSettingsMode`.